**Scoping memo: sorting the requested integrations for the reporting agent**

The reporting agent runs on Claude Managed Agents (beta), with one vault of credentials per customer. Most requests call for `environment_variable` credentials, where the sandbox sees an opaque placeholder and the real secret is inserted at egress. Here is how the requests sort.

**Approved: Notion.** The client sends its API key unchanged in a request header, so substitution works.

**Approved with a change: the analytics service.** Its client performs an OAuth client-credentials grant, sending a stored secret and receiving a session token. Vault substitution runs in the outbound direction only, so nothing would hide the returned token, and it would arrive in the sandbox unredacted. Our backend will run the grant and store the resulting token in the vault.

**Declined for this credential type: the AWS client.** It signs each request with SigV4, computing the signature from whatever value it finds locally. Inside the sandbox that value is the placeholder, so the signature it produces is invalid.

**Two limits to plan around**

- A vault accepts at most 20 credentials. Sales has discussed customers with 25 integrations, and those will not fit in a single vault.
- The key of a credential is permanent. That key is `secret_name` for environment variable credentials and `mcp_server_url` for MCP credentials. Changing either one means archiving the credential and creating another, so confirm the variable name that each client reads before provisioning customers.

One further condition applies to the whole plan: environment variable credentials are not yet supported with self-hosted sandboxes.